Claude Managed Agents was taken up quickly at Rakuten. When it arrived, the company deployed agents across four business functions, namely product, sales, marketing, and finance, within a week. Those agents were connected to Slack, Microsoft Teams, and Rakuten's own task system, according to Anthropic's July 2026 customer article about Rakuten.